Mei-Lin, IT lead at a port authority, has a recurring reminder to check whether Claude for government funds are about to run dry. She worries about missing it during a busy week.

Spend alerts cover this. As the balance of the billing account (the funding pool that pays for her organization) runs low, a spend-alert banner appears on every page of the organization admin portal, and an email goes to the organization's Owners and Primary Owners. Both happen again when the balance runs out and requests are refused. Mei-Lin receives the email if she holds one of those two roles. One exception applies: an organization that has only Anthropic-managed seat tiers gets neither the banner nor the email. The port authority uses self-managed seat tiers, which draw directly on the balance, so it gets both.